# Five Mistaken Beliefs About Custom Agent Skills on Claude Platform

Custom Agent Skills are folders of instructions, scripts and resources that a developer uploads to a workspace for Claude to use through the API. The assumptions below sound reasonable and are wrong.

**"A Skill uploaded for one end user stays private to that user's session."** Custom Skills have no per-user, per-conversation or per-session scope. The whole workspace shares them, and any API key with access to that workspace is able to read them, use them and delete them.

**"Separate workspaces restrict access on every platform."** Claude Models on Google Cloud (Anthropic managed) is an exception. There, Google Cloud's identity and access management (IAM) controls access, and an IAM role extends to all workspaces in the project. Workspaces that share a project therefore place no limit on who can read, use or manage their resources.

**"An organization can create as many workspaces as it has tenants."** The default allowance is up to 1,000 workspaces per organization. Going beyond that for tenant isolation requires a conversation with the account team.

**"Every Skill needs a unique `display_name`."** The field can be skipped entirely, in which case its value derives from the `name` in the Skill's `SKILL.md` file. A value supplied explicitly may be as long as 255 characters and may duplicate that of another Skill in the workspace.

**"The attached file name is a cosmetic detail of the upload."** Uploaded files are identified by exactly that name. In cURL it is given with the `;filename=` suffix, and in the SDKs it comes from the file name arguments.